Push, email, SMS, RCS, in-app messaging and Live Activities are the six channels across which AI agents can help create personalized messaging, according to a listing in the Claude marketplace. The listing calls this omnichannel messaging and describes the agent's role as helping to create it. The connector behind the claim is the OneSignal MCP server, a Model Context Protocol server that gives agents direct access to OneSignal's customer engagement platform.